**Stopping all label blocking at once in Claude**

An organization on a Claude Enterprise plan that wants to stop blocking all of its Microsoft Purview sensitivity labels (a beta feature) does so by disconnecting its Microsoft Entra tenant from Claude. People might still find labeled content refused in the Microsoft 365 connector afterward, because any other Claude organization linked to that tenant keeps its own labels blocked there. Disconnecting doesn't withdraw Claude's approval on the Microsoft side either; that approval has to be removed separately, inside Microsoft Entra.